**Q: I'm new to the Compliance API. Which event shows that someone changed auto-connect settings on one of our MCP servers?**

Filter for `mcp_server_managed_auth_updated`:

```
GET /v1/compliance/activities?activity_types[]=mcp_server_managed_auth_updated
```

Auto-connect is another name for enterprise managed authorization, and this activity records that an MCP server's managed authorization settings were set, changed or cleared. It also covers settings that were supplied while the server was being added or edited, so those changes show up under this type too.

Each activity identifies the server with two string fields, `mcp_server_id` and `mcp_server_name`. The feed is paginated, so keep requesting pages until `has_more` is `false`.